A researcher studying agent behavior needs three things from a demo: somewhere contained for shell commands and scripts to run, a record of each session to review afterwards, and a way to try individual tools herself.

The computer-use-best-practices quickstart in Anthropic's anthropics/claude-quickstarts repository covers all three on macOS. Its `bash` and `python` tools are sandboxed through `sandbox-exec`, with the profile kept in `sandbox/`. Trajectories, the records of what the agent sent and received, are written under `runs/…`, and a Streamlit viewer displays them:

```bash
python -m streamlit run dev_ui/trajectory_viewer/app.py
```

A FastAPI debug panel lets her exercise tools by hand. The README still strongly discourages running the agent outside a virtual machine, because it has full control of the mouse, keyboard and screen.